To see which values Anthropic receives when a Google Cloud workload federates to the Claude API through Workload Identity Federation (WIF), decode the workload's Google identity token. A token fetched from the metadata server with `format=full` and the Anthropic audience looks like this:

```json
{
  "iss": "https://accounts.google.com",
  "aud": "https://api.anthropic.com",
  "sub": "104892...",
  "azp": "104892...",
  "email": "inference-worker@my-project.iam.gserviceaccount.com",
  "email_verified": true,
  "exp": 1775527120
}
```

Google's issuer URL sits in `iss` and the audience in `aud`. The other claims shown are `sub`, `azp`, `email`, `email_verified`, and `exp`.